**Once Claude has diagnosed a metric anomaly, where does the finding go, and who decides what to do about it?**

Under the "closing the loop" play in Anthropic's AI-native SDLC playbook (August 2026), the agent writes its diagnosis as a file called intent.md, in the format of Stage 1: Plan. It covers the anomaly and its evidence, a proposed outcome, the affected systems, and any open questions. The service owner or on-call engineer triages the queue, choosing to fix now, schedule, or dismiss, and routes product-facing findings to the product owner. Dismissals tune the detection bands and help reduce noise. When a fix ships, an eval for the incident is added, following the playbook's continuous evals play, so that such issues are protected against in future.